Before recommending a coding tool to a large client, a technology consultant wants evidence that it already runs at real scale, with many people using it and companies paying for it.

Anthropic's case study on Windsurf, the AI coding platform that uses Claude, gives three figures he can cite. Windsurf had 800,000+ active users. It had 1,000+ enterprise customers. With Claude, it processed over 100M tokens per minute, tokens being the units of text that a language model handles. The first two numbers describe the size of Windsurf's user and customer base, and the third describes the volume of text moving through its system. In his report, the consultant should attribute all three to Anthropic's case study, since they describe Windsurf as that document presented it.